A technical writer at a university library has been asked to draft the text that tells a catalog agent about its function for renewing loans. Her first attempt runs to three paragraphs and covers the history of the lending system. She asks how long it should be and what belongs in it.

In the tool spec template from Anthropic's single-agent-loop-kit (`skill/templates/tool_spec.md`), this text has its own field, "Description the agent sees", and the guidance is "what it does and when to use it, one or two sentences". The reader of this field is the agent, and two things go into it: the tool's action and the occasion for calling it. The writer cuts her draft to one sentence saying that the tool renews a loan and a second saying when to use it. Inputs, wrapped APIs and preconditions have separate fields in the template.